A brief Roth conversion window opened by a move between tax brackets, or an order of withdrawals that saves money across decades, is the kind of point a person may never think to raise. One way to uncover such points is to continue the conversation with Claude Opus 5.5 after its first analysis and ask, "What would a financial planner flag about this plan that I haven't asked about?"